Suppose a team signs in to Claude Desktop with Claude accounts and should work on one shared development machine. The administrator wants no Desktop sessions running Claude Code on users' own computers, one saved SSH connection ready for everyone, and SSH sessions restricted to that connection's host. The following `managed-settings.json`, deployed as Claude Code managed settings to users' computers, does all three:

```json
{
  "disableDesktopLocalSessions": true,
  "sshConfigs": [
    {
      "id": "shared-dev-vm",
      "name": "Shared Dev VM",
      "sshHost": "dev.example.com"
    }
  ],
  "sshHostAllowlist": ["dev.example.com"]
}
```

Blocking local sessions is the job of `disableDesktopLocalSessions` (Desktop v1.37937.0 or later), the saved connection comes from `sshConfigs`, and the host limit comes from `sshHostAllowlist`.